When an Enterprise organization's custom role grants and its connector approval setting differ in how much they permit, Claude Cowork follows whichever layer is most restrictive. The setting involved is **Allow "Always allow" for connector tools**, which determines whether members may skip approving write-capable connector tools for each task. Because the two layers combine this way on Enterprise plans with separate Chat and Cowork options, a more permissive layer doesn't override a stricter one.